A regional football league runs a match-report writer on a rented server, and several volunteers can log in to that machine. The developer who set it up worries about what happens if someone copies the Claude credential.

Two Claude Platform controls shrink the harm. The first limits time: when you create a Developer API key (the secret sent with each Claude API request) in the Claude Console, you choose an expiration, such as 7 days, 30 days or a custom date and time. A stolen copy is useless after that, and the expiration can't be changed later. The second limits place: IP allowlisting, which is in beta, restricts where a key works.

Neither control is a reason to wait once a leak is suspected. In that case the developer should disable or delete the key on the API keys page at `platform.claude.com/keys/api-keys`.